Sofia builds a Model Context Protocol (MCP) server for an outdoor events company. It asks the client to have an LLM compare conditions in two cities. Her current workaround describes a weather function in the prompt text and parses whatever comes back.

MCP's `sampling/createMessage` request can offer tools directly. Each definition in the `tools` array of the params has a `name`, a `description` and an `inputSchema`:

```json
{
  "messages": [
    { "role": "user", "content": { "type": "text", "text": "What's the weather like in Paris and London?" } }
  ],
  "tools": [
    {
      "name": "get_weather",
      "description": "Get current weather for a city",
      "inputSchema": {
        "type": "object",
        "properties": { "city": { "type": "string" } },
        "required": ["city"]
      }
    }
  ],
  "toolChoice": { "mode": "auto" },
  "maxTokens": 1000
}
```

The client MUST return an error for `tools` or `toolChoice` if `ClientCapabilities.sampling.tools` is not declared. Sampling is deprecated as of protocol version 2026-07-28 (SEP-2577) and remains specified for at least twelve months.